Halfway through connecting Zoom to his company's S3 bucket, Oluwaseun, a cloud engineer, reaches a form field asking for a role identifier, and he also needs a Zoom account number he has never seen.

He is setting up Cross Account Access for Bring Your Own Storage (BYOS), the Zoom Video SDK feature that saves cloud recordings directly to Amazon S3. The Zoom plugin for Claude says to enter the role's ARN, its AWS identifier, in this format:

```
arn:aws:iam::YOUR_AWS_ACCOUNT_ID:role/ZoomArchivingRole
```

The Zoom Account ID can be found in two places: the help text below the ARN field, or the Get Account Settings API. Oluwaseun needs it because the role's trust relationship checks that `sts:ExternalId` equals that Zoom account ID.